The engineering lead at a public aquarium is asked to justify an afternoon spent relabeling the instruction folders that Claude uses for feeding schedules, exhibit signage and group bookings. Each department labeled its own, and no two follow the same style.

The folders are Agent Skills, and one consistent naming pattern across them brings four benefits. Skills become easier to reference in documentation and conversations. A name reveals what the Skill does. Organizing and searching through multiple Skills gets simpler. The skill library stays professional and cohesive.

To get there, the lead chooses a single pattern and applies it to the `name` field in every `SKILL.md`. With gerund form (verb + -ing), the style Anthropic suggests considering, the set reads `planning-feedings`, `writing-signage` and `booking-groups`. Each name sticks to lowercase letters, numbers and hyphens, as the field requires.